**Telling an agent which memory store holds what**

With two memory stores mounted in one Claude Managed Agents session, the developer can explain the purpose of each: one keeps a customer's personal preferences, and the other keeps product guidance to check before recommending items. These explanations are written per store, at attachment time, in the `instructions` string of each `resources` entry. Memory stores keep files across sessions and are part of the public beta. In the Anthropic Python SDK:

```python
resources=[
    {
        "type": "memory_store",
        "memory_store_id": store.id,
        "access": "read_write",
        "instructions": "This customer's personal preferences.",
    },
    {
        "type": "memory_store",
        "memory_store_id": catalog.id,
        "access": "read_only",
        "instructions": "Brand-wide product guidance. Consult before recommending items.",
    },
]
```